In the logs of a home-brewing app, the line for each recipe PDF sent to Claude shows an ID followed by a blank where a date should be. The C# developer can't tell whether this is a bug or how to label such files.

For the Claude Files API in the Anthropic C# SDK, the blank is expected. `ExpiresAt` on `FileMetadata`, the object an upload returns, is `null` for a file with no expiry, such as one uploaded without `ExpiresInSeconds`. This holds when `client.Files` is called with no beta header, on SDK 12.41.0 or later. Requests that still send the older `files-api-2025-04-14` header get the expiry field back only when it is set, so she keeps the header off and tests for `null`:

```csharp
FileMetadata meta = await client.Files.Upload(new FileUploadParams
{
    File = new BinaryContent
    {
        Stream = File.OpenRead("pale-ale.pdf"),
        FileName = "pale-ale.pdf",
        ContentType = new("application/pdf"),
    },
});
Console.WriteLine(meta.ExpiresAt is null ? "no expiry" : $"{meta.ExpiresAt}");
```